One letter separates the idle notification that Anthropic POSTs to a Claude Managed Agents webhook endpoint from the idle event on the server-sent events (SSE) stream. The webhook says `session.status_idled` and the stream says `session.status_idle`. Outcome grading differs more: `session.outcome_evaluation_ended` by webhook, `span.outcome_evaluation_end` on the stream. A handler needs its own constants, because webhook `data.type` values and SSE event types are two separate namespaces.